Visual design and user experience in a Model Context Protocol (MCP) host that supports MCP Apps are decided by that host. Responsibility for a particular app built on the extension stays with whoever wrote it. The standardized part is the contract for interoperability and security, and that contract, not host product choices or individual apps, is what the MCP Apps Working Group handles.